On a research vessel with a patchy satellite link, a technician maintains laptops that got Claude Desktop from an offline install with automatic updates switched off. One morning a laptop shows a request to reinstall the app, and he wonders why it did not fetch the missing piece by itself.

This matches a change in Claude Desktop v19.28495.1 (2026-12-15) for third-party (3P) deployments. It applied to offline installs with the `disableAutoUpdates` setting on. When a packaged file could not be installed, Claude began asking for a reinstall, and it no longer contacted Anthropic's download server.

Waiting for a better connection therefore won't help this laptop, because the app makes no attempt to download the file. The technician reinstalls Claude Desktop as the prompt asks. The change described only installs that are both offline and have `disableAutoUpdates` on.